**`capabilities.async_tools` in the Claude Models API**

`capabilities.async_tools` reports whether a model in the Claude Models API accepts async tools. The term covers three things: the `wait_20261101` tool, a `tool_result` whose `status` is `running`, and later results for the same tool call. When the entry's `supported` boolean is false, a request that uses any of the three gets a 400 from that model.

```json
"async_tools": {
  "supported": true
}
```